A Claude API request can feel slow in different ways, and each has its own metric. The wait before anything at all appears is time to first token, abbreviated TTFT. The wait until the complete final answer has arrived is time to last token, or TTLT. How quickly text is produced between the first token and the last is output tokens per second, or OTPS. This three-part breakdown is how the Claude Cookbook's "Latency Optimization on the Claude API" notebook measures speed.